**I updated the agent, so why is some work still on the old model?**

*I figured that once the agent's model changed, everything using that agent would follow. But my scheduled runs haven't switched.*

Not everything follows. Updating a Claude Managed Agents (beta) agent gives it a new version, and three things stay on the old one:

- version pins, where you name a specific agent version when creating sessions
- scheduled deployments
- other agents that list this agent

You have to move each of these to the new version yourself. The work can cascade, too. When you update an agent so that its list points to the new version, that agent also gets a new version. Its own pins, deployments, and listing agents then need the same treatment, and so on for every agent you update.